Install scopes in Claude Code follow an order of precedence when one plugin is set at more than one of them. The local setting, in `.claude/settings.local.json`, overrides the project setting. The project setting, in the committed `.claude/settings.json`, overrides the user setting in `~/.claude/settings.json`. Local scope covers you in one repository, project scope covers everyone in the repository, and user scope covers you in every project on the machine.